# Sign-off sheet before real traffic reaches an EFS workspace

Use this sheet for Enterprise Frontier Safeguards (EFS), in beta, on Claude Models on Google Cloud (Anthropic managed). It assumes that you saved your bucket under both **Sealed Safety Data storage** and **Safety Case and Transcript storage** and have sent test requests, with no sensitive data, to the EFS workspace.

| Line | What to record | Passing result | If it doesn't pass |
| --- | --- | --- | --- |
| A | Whether another workspace already sends data to this bucket | No other workspace does | Ask your Anthropic account team before real traffic. |
| B | Arrival time of the first new object under `safeguards-data/slab/` in your organization's folder of the bucket | An object has arrived | Send test requests only. |
| C | Time elapsed since line B | 10 minutes | Send test requests only. |
| D | Value of **Cases, transcripts** under **Data retention** | Your bucket | Contact your Anthropic account team before real traffic. |

Line A comes first because it decides whether lines B and C mean anything. In a bucket that another workspace already feeds, fresh objects don't establish that the new workspace's change took effect, so counting 10 minutes from one of them isn't a reliable signal.

Lines B and D are the two independent checks, and one can't stand in for the other. Line B is read in the bucket, and the objects it counts are Sealed Safety Data only. Line D is read in the Claude Console: go to the Workspaces page at https://platform.claude.com/settings/workspaces and select the workspace. A missing field fails line D, as does any value other than your bucket.

Real traffic starts once both checks have passed and the wait in line C is over.